Two partners at a small firm compare their review briefs. Sam has a research provider connected and sees its material in his document. Nadia has none, and her market topic appears with no citation.

Both results follow the `pre-meeting` skill in Anthropic's Claude for Financial Advisors plugin. For Sam, the skill tells Claude to read a research piece from a vetted research platform with that provider's own tools, never by fetching the piece's `source_url`. A search never carries a client's name, account, holding or anything else that identifies them.

For Nadia, with no vetted provider connected, a market topic becomes a plain-English discussion point with no outside source. If she had asked for articles or research, the skill would treat that as a request for a web search, and Claude would say in chat that no vetted provider is connected and that the findings are not vetted.